**Claude Fable 5.1 came out in September 2026, so it should know about a library release from that August, right?**

Don't count on it. The release date of September 1, 2026 is later than the model's cutoffs. Claude Fable 5.1 has a training data cutoff of June 2026, and its reliable knowledge cutoff is June 2026 as well. The reliable knowledge cutoff is the date through which a model's knowledge is most extensive and reliable. On Claude Fable 5.1 the two dates coincide, so June 2026 is the only month to remember. A library version from August 2026 falls after both, so include its release notes or reference text in your prompt.